**Q: I want a "show reasoning" panel in my Java app, but `t.thinking()` hands me an empty string on Claude Sonnet 5.6. Is that a bug?**

**A:** No, it is the default. On Fable 5/5.1/5.2, Mythos 5/5.1/5.2, Opus 4.7+ and Sonnet 5+, the thinking display setting defaults to omitted, which leaves the thinking text empty. Claude Sonnet 5.6 falls in that range. To receive text, opt in by setting the display to `SUMMARIZED` on the adaptive thinking config in the Claude API Java SDK:

```java
.thinking(ThinkingConfigAdaptive.builder()
    .display(ThinkingConfigAdaptive.Display.SUMMARIZED)
    .build())
```

Then fill your panel from the thinking blocks of the response, where `block` is each `ContentBlock` in `content()`:

```java
block.thinking().ifPresent(t -> System.out.println("[thinking] " + t.thinking()));
```